A project coordinator renames her budget workbook and moves it to another folder. When she opens the Claude pane, her earlier conversation is offered to her instead of appearing automatically as it did yesterday.

The behavior comes from `claude.fileId`, a random identifier that Claude for M365 writes into an Excel, PowerPoint, or Word document as an add-in setting when the task pane opens. It lets the add-in recognize the file after a rename or a Save As, and reopen the user's most recent conversation in that file the next time the pane opens there. A Save As copy keeps the same identifier. In such a copy, or in the same file under another name or folder, the pane offers the earlier conversation rather than reopening it.